The `id` attribute on each item from the `anthropic_beta_skills` data source is the skill's unique identifier. It is a read-only String in the Anthropic Terraform provider, which is public beta software. Anthropic's documentation for the provider notes that the format and length of these IDs may change over time, so a configuration should not count on a fixed pattern or size.

```hcl
data "anthropic_beta_skills" "all" {}

output "skill_ids" {
  value = [for s in data.anthropic_beta_skills.all.items : s.id]
}
```